On a site visit, a community garden coordinator called Hamid took a photo of a hand-drawn layout pinned to the shed wall. He also has a few sentences describing where the raised beds should go. His question is whether he must retype everything as words, or whether the picture can be used directly to make a model.

With the SketchUp connector for Claude, an integration listed by Trimble in the Claude marketplace, he can use both. Once the connector has been set up, a user can ask Claude to create a SketchUp model from text prompts, images or other inputs. Setup comes first: Hamid adds the connector to Claude, then gives Claude his photo and his written notes and asks it for a SketchUp model of the layout.